**Worked Example: 500 Customer Contracts Through ai-tool-handoff**

Suppose a deal's diligence includes 500 customer contracts on similar paper, and the team needs the change-of-control clauses. The walkthrough applies ai-tool-handoff, the skill in the corporate-legal plugin of Anthropic's claude-for-legal repository that hands clause extraction to tools like Luminance or Kira.

The category passes all three required tests. It exceeds 50 documents, the count below which simply reading is faster. Change of control is among the clause types the tool is good at, along with assignment, exclusivity, MFN (most favored nation), termination and auto-renewal. The documents are reasonably uniform, with no letters or board minutes mixed in.

*Step 1, prepare the batch.* The contracts are identified from the VDR (virtual data room) inventory. Extraction targets come from the practice CLAUDE.md, the plugin's configuration file, and the materiality threshold is noted for filtering the output.

*Step 2, load.* Assume that file names someone other than Claude as loader. Claude writes a load request listing the documents and VDR folder, the tool workspace, the targets and a return date, asking for flags only where a target is present. Had Claude been named, it would generate load instructions instead.

*Step 3, QA the output.* Assume the trust level is "Full human review of flagged". In the skill's own numbers, 80 documents are flagged and a human reads each one, skipping 420 clean contracts.

*Step 4, judgment layer.* Each flagged provision is tested against this deal. Stock sales, asset sales and mergers have different triggers. The contract's definition might turn on majority ownership, board control or something else, and a carve-out might cover the transaction type. The skill calls this the part the tool can't do. Results go to diligence findings in house format.